Claude's OpenTelemetry tracing feature carries stable status on the Claude API, Amazon Bedrock, Amazon Bedrock (bedrock-runtime), Claude Platform on AWS, Claude Models on Google Cloud (Anthropic managed), Claude Models on Google Cloud (Google managed), and Microsoft Foundry. That list describes the feature overall. API tracing, the part set up by adding a destination, is narrower and works only on the Claude API, Claude Platform on AWS, and Claude Models on Google Cloud (Anthropic managed).